The **Web search** toggle under **Data sources** in **Organization settings > Capabilities** lets an Owner turn off web search for the whole organization, in both chat and Cowork. Cowork (local mode) in Claude Desktop follows this organization setting, and applying the HIPAA configuration, a Claude Enterprise organization setting, leaves it unchanged. If web search is on and the organization's own policy forbids it, someone has to turn it off deliberately.